**`claude plugin validate` and `.mcp.json`**

`claude plugin validate` is a shell command that checks a Claude Code plugin directory without loading the plugin. If a server entry in the plugin's `.mcp.json` fails the schema, the command reports that entry as an error. This check depends on the version: before v2.1.281, `claude plugin validate` didn't check `.mcp.json`, so earlier versions don't flag such an entry.